Before setting up a containerless self-hosted sandbox on Cloudflare, a developer authenticates with a single run of `ant auth login` or, as an alternative, exports `ANTHROPIC_API_KEY` in the shell. The tooling required alongside that is `jq`, Node 20+ and version 2.0 or later of the `ant` CLI, together with a Cloudflare account. These are the requirements of the `cloudflare-worker` demo under `managed-agents/self-hosted-sandboxes/` in the claude-quickstarts repository.